A museum's visitor-services coordinator has one batch of survey comments to sort into complaints and everything else. The sorting happens once, and the definition of a complaint isn't going to be revised. A colleague points her to Anthropic's content policy enforcement cookbook in the claude-cookbooks repository.

Its README says the approach is more than she needs. The cookbook's pattern has three parts: a compiler in which Claude turns policy clauses into rules, an extractor in which Claude reads content into typed fields, and a plain-Python rule engine that decides the verdict. The README calls this "overkill for one-off classification with no policy-change story," because a single classification prompt does the job.

The pattern fits policies that change often and content re-checked across policy versions. Neither applies to her, so she can describe the categories in one prompt and supply the comments.